**Why an agent misses decisions made in meetings and DMs**

An AI agent on a team can act only on information that has been written down somewhere it can reach. A choice settled aloud in a meeting, or in a private direct message, is effectively absent for that agent until a person shares it. For this reason Claude Academy's course "Building effective human-agent teams" asks that such decisions be posted before the day ends, part of making the team's work open and shared by default.